A data analyst asks Claude in Slack to clean a spreadsheet, gets an answer, and goes to lunch. He wonders whether the machine doing the work is still running, and whether he must start a new thread when he returns with a follow-up question.

In Claude Tag, Claude working inside Slack, each task uses a sandbox: the computer where Claude runs commands and keeps working files. A few minutes after a session finishes its turn, that sandbox is released. When the next message arrives in the thread, the same session resumes in a fresh sandbox. A thread's session keeps resuming this way for as long as people use the thread.

The analyst can simply reply after lunch. The conversation carries over, but files that existed only in the old sandbox do not, and Claude recreates them if asked.